**Should I add up successive `session.usage` events?**

*Quick one: are the numbers in a Managed Agents `session.usage` event increments or totals? What's inside?*

Totals. In Claude Managed Agents (beta), each `session.usage` event is a cumulative snapshot with the same figures as the session object, so keep the latest one instead of summing them.

The snapshot holds the `usage` object, plus the session's `budget` when the session has one. C# and Go name these `Usage` and `Budget`. An excerpt of a `usage` object:

```json
{
  "input_tokens": 5000,
  "output_tokens": 3200,
  "list_cost": {
    "amount": "187",
    "currency": "USD"
  },
  "active_seconds": 342.5
}
```

Here `list_cost` is a whole number of cents in a string, so "187" is $1.87. Sessions without a budget don't include one in the snapshot, so handle its absence.